**Can a refresh error reveal whether a token was already dead?**

It depends on what happened to the account that bills customers. If that account was swapped for another, `auth.claude.com` separates the cases: working tokens get `unauthorized_client`, while revoked or expired ones get `invalid_grant`. If it was archived, working tokens still get `unauthorized_client`, but a revoked or expired token can receive either error, so `unauthorized_client` alone doesn't show the token's state. The account in question is the operator service account of a Linked billing app, part of the Claude Platform OAuth beta.